An on-call engineer wants to adjust the agent that triages his service's errors on a schedule. He also wants the deployment to pick up the revised agent, and he expects that to be a separate chore.

In the claude-quickstarts version of the Sentry × Claude Managed Agents example, one script covers both needs. The agent is defined in YAML under `agents/sentry-triage/`, next to the definitions of the vault and the environment. He edits the YAML and then re-runs the script that created those resources:

```
./agents/setup.sh
```

Re-running it also re-pins the deployment to the new version of the agent, so editing the file and running the script is the whole procedure. If he remembers `update_agent.py` from the older version in anthropics/claude-cookbooks, he will not find it, because that script was removed in the move.